Termination Reviewer, Hire Reviewer and Worker Classification Screener are jurisdiction-aware agents in the `employment-legal` plugin of Anthropic's Claude for Legal. Termination Reviewer (`/employment-legal:termination-review`) runs a proposed termination against jurisdiction-specific risk flags. Hire Reviewer (`/employment-legal:hiring-review`) reviews offer letters and restrictive covenants with a jurisdiction check. Worker Classification Screener (`/employment-legal:worker-classification`) tests a proposed engagement against the controlling state test. A risk flag from these agents aids the attorney's own analysis and does not state Anthropic's view of the law.